**Questions and answers: the tools and the trail collection behind the AllTrails plugin for Claude**

*How many tools does the AllTrails plugin for Claude provide?*
It provides five. In the order shown on its Claude marketplace listing, they are:

```
find_trails_near_location
get_trail_weather_overview
find_trails_within_bounds
search_trails_by_name
get_trail_details
```

*Is there a pattern in the tool names?*
Two begin with `find`, one begins with `search` and two begin with `get`. The `find` and `search` names use the plural "trails," while both `get` names use the singular "trail."

*How large is the AllTrails trail collection?*
The marketplace listing puts it at more than 500,000 trails and describes them as curated.

*What comes with those trails, and who supplies it?*
The trails include ratings, photos and reviews. The listing attributes these to the AllTrails community, which it sizes at over 90 million trail-goers.

*Who calls AllTrails the most popular platform of its kind?*
The claim appears in the AllTrails listing in the Claude marketplace, which describes AllTrails as the world's most popular and trusted outdoor exploration platform.

*Is AllTrails presented as being only for major trips?*
No. By the listing's account, AllTrails serves local walks as well as bucket-list adventures, and it helps people discover new places and connect with the outdoors.